**Can I stop self-hosted Claude Managed Agents from reading the Amazon Bedrock model catalog, and what is that lookup for anyway?**

Yes, the lookup can be skipped. Set `inference.list_models` to `false` in the server's settings file:

```yaml
inference:
  provider: bedrock
  region: us-east-1
  list_models: false
```

As for its purpose: a self-hosted Claude Managed Agents server reads Amazon Bedrock's model lists so that agents can use a model that came out after the server's own release. For that to work, the AWS identity the server signs with needs `bedrock:ListFoundationModels` and `bedrock:ListInferenceProfiles`, both on resource `*`. If you expect agents to name models newer than your server release, leave the lookup on and grant the two permissions.